**`vsdkReportCloudRecording`**

`vsdkReportCloudRecording` is an operation ID in the Zoom Video SDK API. The operation gets the cloud recording usage report and is called with GET on the base URL `https://api.zoom.us/v2`:

```
GET /videosdk/report/cloud_recording
```

The partner-built Zoom plugin in anthropics/knowledge-work-plugins lists it under the Video SDK Reports tag in `video-sdk-api.md`. That file advises checking the Zoom API Hub operation page for the exact scopes before implementation, since scopes are defined per operation.